**Who runs the servers behind a Claude connector?**

The tools of a Claude connector can change at any moment if its developer chooses to change them, and the handling of a user's data can be outside Anthropic's control, on servers that Anthropic doesn't operate. These conditions describe every third-party connector, meaning one that someone other than Anthropic built. The review label makes no difference here: the same holds for Verified, Community and Custom connectors from outside developers.